**Checking that nothing broke**

A quality assurance analyst has been asked to look over a colleague's change to the C# client that their team uses for the Claude API. Before reading a single line, she wants to run the project's automated checks, but she does not know which command the maintainers intend for that.

For the Anthropic SDK for C#, in the GitHub repository anthropics/anthropic-sdk-csharp, CONTRIBUTING.md names one script under "Running tests":

```sh
$ ./scripts/test
```

It sits alongside the repository's other helper scripts. On a fresh clone, the guide's setup steps are `./scripts/bootstrap` and `./scripts/build`, which install required dependencies and build the SDK. The analyst sets up her copy that way and then runs `./scripts/test` to execute the tests with her colleague's change in place.